A community theater's box-office MCP server reaches Claude through a hand-provisioned tunnel, and its 90-day server certificate is running out. The volunteer developer expects to build a new certificate authority (CA) and upload it again.

For MCP tunnels on Claude Platform (research preview) deployed with Docker Compose without programmatic access, the CA registered in the Claude Console stays the same. She signs a new server certificate with the existing CA and replaces `data/tls.crt`. From inside `mcp-tunnel/`, setting `TUNNEL_DOMAIN` first if the shell is fresh:

```bash
export TUNNEL_DOMAIN=YOUR_TUNNEL_DOMAIN_HERE
openssl req -new -key data/tls.key -out /tmp/server.csr \
  -subj "/CN=${TUNNEL_DOMAIN}"
openssl x509 -req -in /tmp/server.csr \
  -CA data/ca.crt -CAkey data/ca.key -CAcreateserial \
  -out data/tls.crt -days 90 \
  -extfile data/tls.ext
```

The proxy polls `tls.cert_file` and reloads the certificate automatically, with no restart.